**A comic publisher re-uploads pages that were never missing**

A comic publisher's lettering script treats every 404 as a lost file and uploads the page again, and now the upload returns 404 too. The script runs in a `limited` cloud sandbox on Claude Managed Agents (beta), using a key that belongs to an illustrator's organization instead of the session's.

The key's owner explains both results. From such a sandbox, file upload and download requests made with another organization's key return 404. Other Files API requests with that key return 403, so seeing both codes together points to the same cause.

These errors roll out in stages from December 14, 2026. Retrying won't help. The developer should check which organization owns the key and move requests that need the illustrator's key out of the sandbox.